Anthropic may access a Workspace's Inputs, Outputs, and other data for safety and security purposes, and keeps them for 30 days by default, once a zero data retention organization on the Claude API opts that Workspace into retention. The Claude Console option that produces this behavior is labeled "Standard data retention (30-day retention)" on the Data retention page.